**Q: `ui.key` hook in a Claude Code mod: how much time do I get per key press?**

You share 50 milliseconds. That is the combined execution time of all `ui.key` hooks for one key press, so it isn't a separate allowance for each hook. If several hooks handle the same press, their times add up against the one budget.

Mods API calls are included in those 50 milliseconds. This differs from the general limit on a hook's own execution time, which leaves out time spent in most mods API calls. A call such as `$.fs.read` or `$.http.fetch` made inside a `ui.key` hook uses up the budget. Claude Code skips a hook that exceeds a time limit. The `ui.key` event itself requires Claude Code v2.1.333 or later.